Yusuf is planning a Claude Desktop rollout for a publishing company and has two rows in his spreadsheet: one configuration for the Claude tab that editors use, and a second for the Code tab that the web team uses. He expects to maintain both by hand and keep them in sync.

With Claude Desktop on third-party (3P), the second row is unnecessary. An administrator configures one profile, and both the Claude and Code tabs honor it. Code is the embedded Claude Code interface, and when the app starts a Code session, it translates the Claude Desktop on 3P configuration keys into the equivalent Claude Code settings and hands them to that session. Keys arrive in one of two ways. Always applied keys, such as the inference provider and models, go directly to the Claude Code process. Managed policy keys, such as the sandbox limits, can be replaced by Claude Code's own managed settings.